Changes that get reverted, or stopped components that start up again, can disrupt a Kubernetes upgrade of self-hosted Claude Managed Agents when a deployment tool manages the installation. Prevent this by disabling the tool's syncing until all components are back up and its source agrees with the deployed state. In a tool such as Argo CD, the feature to turn off is automated sync.